A restaurant group's HR coordinator pulls up the staff list and sees fifty names. A second check, run moments later, says that the company has no staff and cannot pay anyone.

Trap 7 of the QuickBooks report traps file in Anthropic's Small Business plugin records this contradiction. The two QuickBooks calls are answered from different places, and on one company in the same minute they returned:

| Call | Answer |
|---|---|
| `qbo_payroll_get_employees` | `total_count: 50` |
| `qbo_payroll_get_company_payroll_readiness` | `has_employees: false`, `run_payroll_ready: false` |

The file says this is not thin data, since fifty employees came back. The readiness tool is reporting a state that its sibling call disproves. It is a different failure from a payroll source that simply returns nothing, and the plugin's `payroll-prep` skill treats the two cases differently.